A solutions architect is sketching a chat assistant for suppliers and wonders how to split the job between the part that thinks and the part that carries messages. Lotte Homeshopping, a Korean home shopping operator, split it between two vendors for its assistant Moni. According to Anthropic's case study, the company evaluated numerous solutions over several months, testing various platforms and AI providers, and then selected Claude deployed through Sendbird. Sendbird is a messaging platform. In this arrangement Claude, Anthropic's AI model, powers the conversational experiences, and Sendbird handles the messaging infrastructure, the security and the delivery mechanisms.